Nadia maintains a review tool for a customer-chat product built on the Claude API. For each case Anthropic sends, she wants to show which messages were flagged and whose they were. She has been searching for a way to page through a case's messages, and some rows show no owner.

No such paging is needed. Each case from the beta List Review Cases endpoint (`GET /v1/compliance/review/cases`) has a `transcripts` array of the flagged messages. It holds at least one entry and isn't paginated. Every entry has an `item_id`, the ID of the flagged message, and a `user_profile_id`, the ID of the user profile that the message belongs to.

The owner is null when the message belongs to no profile, or when the profile can no longer be looked up. In Python, with `case` as one item of `data`:

```python
for t in case["transcripts"]:
    print(t["item_id"], t["user_profile_id"] or "no profile available")
```